A QA tester wants to look over the sample records behind Anthropic's fraud-review agent so that he can compare them with what the agent reports. He does not know where the example data comes from or which code reads it.

The loader is `seed.py`, part of the `managed_agents/mongodb_on_cma` package in the claude-cookbooks repository. That package is setup boilerplate for the "Fraud Review Agent with MongoDB Atlas and Claude Managed Agents" cookbook. The module loads the cookbook's fixture, meaning its prepared example data, from this path relative to the package:

```
../example_data/mongodb_on_cma/
```

The fixture is plaintext, so he can go to that directory and read it there. The package describes the two related duties separately: `seed.py` loads the fixture, while `tools.py` covers MongoDB Atlas setup, which includes seeding the collection.